**Q: If Claude Code can't get our latest server-managed settings, I'd rather it not run at all. Possible?**

Yes, with `forceRemoteSettingsRefresh`, which gives you fail-closed enforcement:

```json
{
  "forceRemoteSettingsRefresh": true
}
```

When the key is `true`, a Claude Code session that fetches server-managed settings (policy delivered from the claude.ai console or a gateway) waits for a fresh fetch at startup. If that fetch fails, the session exits.

Keep two limits in mind. The behavior covers sessions that fetch server-managed settings, and some sessions skip that fetch. The key is also managed-only: Claude Code reads it only from a managed source, so it has no effect in user or project settings files.